`stored_at`, the time at which you stored an activity, defines the range that a Security posture detection rule scans in a security information and event management (SIEM) system. Unless a rule states otherwise, each run covers everything with a `stored_at` after the rule's last completed run. `created_at` is the wrong field for this range, since a Compliance API Activity Feed activity can arrive late. Anthropic's sample queries omit the range, so you add it when you implement them.